**Keeping up with new list versions**

To match customers against the newest Enterprise Frontier Safeguards (EFS) eligibility list, you need each version, and the Claude Console can't provide it. Without API use, request the list and every new version from your Anthropic account team. Each one arrives as a CSV file together with its version ID. Otherwise, update to the latest client SDK or `ant` CLI, which the list and marking samples require, and download the list with the API.